A network engineer at a shipbuilder copied a firewall allowlist from a colleague at another company, and now nobody on her GCC High tenant can reach Microsoft sign-in from Claude Desktop. The borrowed list opened the commercial hosts.

Her organization uses the local Microsoft 365 connector in Claude Desktop on 3P, a server that runs on each user's device and calls Microsoft directly. The hosts it contacts match the `azureCloud` setting. GCC High and DoD deployments use `login.microsoftonline.us` in place of `login.microsoftonline.com`. For Microsoft Graph they use `graph.microsoft.us` in place of `graph.microsoft.com`, or `dod-graph.microsoft.us` when the setting is `us-gov-dod`.

She allows outbound HTTPS to the two `.us` hosts for GCC High, alongside the base egress hosts, the tenant's SharePoint and OneDrive hosts, and `*.svc.ms`. With the local connector, Microsoft 365 data needs no egress to any Anthropic host.